**First agent, be gentle. The model called two of my own tools in one response, and I also want to send the advisor reminder. What goes back, and in what order?**

Build one `tool_result` block for each `tool_use` block, matched by ID, and send them together in a single user message. The reminder to consult the advisor model follows as its own user message. This Python shape comes from Anthropic's example loop for the advisor tool (beta, header `advisor-tool-2026-03-01`):

```python
def run_your_tools(content):
    return [
        {
            "type": "tool_result",
            "tool_use_id": block.id,
            "content": "Replace with your tool output.",
        }
        for block in content
        if block.type == "tool_use"
    ]

results = run_your_tools(response.content)
if results:
    messages.append({"role": "user", "content": results})
if turn == NUDGE_TURN - 1 and not advisor_called:
    messages.append({"role": "user", "content": NUDGE_TEXT})
```

`NUDGE_TEXT` is the reminder, `NUDGE_TURN` is the assistant turn it precedes, and `advisor_called` is true once the advisor has been used.